A server-maintenance chatbot for a small hosting company ends the conversation with a stack trace whenever Claude asks for a program that isn't installed or a file that the service account can't read. The developer's code treats these cases as fatal exceptions.

Both cases belong back in the conversation. The bot uses Claude's bash tool (`bash_20250124`), where Claude requests commands and the application runs them and replies with `tool_result` blocks. A shell failure is returned as the result's `content` with `"is_error": true`, which marks the call as failed. For a missing command, the block inside the `user` message looks like this:

```json
{
  "type": "tool_result",
  "tool_use_id": "toolu_01A09q90qw90lq917835lq9",
  "content": "bash: nonexistentcommand: command not found",
  "is_error": true
}
```

A permission problem uses the identical shape, with content such as `bash: /root/sensitive-file: Permission denied`. In each case the shell's own message tells Claude what occurred.